A handbook policy is not a contract, so words like "heretofore" and "notwithstanding" and nested exceptions are to be kept out, and an employee should need no lawyer to follow it. The one policy that applies in every location runs through five parts: Purpose (a single sentence on why it exists), Scope (who is covered), The rule (what is required, permitted or prohibited), Process (how to request, who approves, what happens if) and Questions (who to ask). This is how the `policy-drafting` skill, in the employment-legal plugin of Anthropic's anthropics/claude-for-legal repository, defines the core policy.